Claude Fable 5, 5.1 and 5.2, together with Claude Mythos 5, 5.1 and 5.2, report usage and are billed by the counts of the tokenizer introduced with Claude Opus 4.7. Token figures measured on a model before Claude Opus 4.7 came from a different tokenizer, so they shouldn't be reused to estimate costs or to judge whether a prompt fits the context window. When migrating, recount prompts through `messages/count_tokens` using the new model's ID, for example `"claude-fable-5-2"`.